Kwame leads a team working on an old monolith and wants Claude Code to start every conversation by investigating and proposing before it begins work. He currently reminds people in chat. Half the team uses the terminal and half uses VS Code.

Making plan mode the starting permission mode solves this, but each group needs its own setting. For the project's terminal sessions, Kwame sets `defaultMode` to `plan` (the `permissions.defaultMode` setting) in `.claude/settings.json`.

That file does not cover the others. Conversations that the VS Code extension starts ignore project settings when choosing their starting permission mode. Each VS Code user sets `claudeCode.initialPermissionMode` to `plan` in their VS Code user or remote settings:

```json
{
  "claudeCode.initialPermissionMode": "plan"
}
```

If a teammate in VS Code reports that the project file had no effect, this missing setting is the thing to check.